Respiro's next release, as of Anthropic's May 1, 2026 profile, was to include voice-guided practices and motion exercises, which creator Kostiantyn Vlasenko was building into the stress management app. He was working from a roadmap that Claude had helped him write, and he was logging seven or eight hours of coding sessions after finishing his regular workday.